The skill-creator plugin's analyzer agent writes freeform notes on benchmark results, and each note has three requirements. It must state a specific observation, be grounded in the data rather than speculation, and help the user understand something the aggregate metrics don't show. The benchmark guidelines add that the agent should be specific about which evals, expectations or runs it is referring to, and should provide context that helps interpret the numbers.